# "Bound to a different conversation" in someone else's app

"The block is bound to a different conversation" is a 400 error from the Claude API that can show up in an app built on a model with preserved thinking, such as `claude-opus-5-6`. It means content ahead of one of Claude's thinking blocks changed, or a thinking block between others was left out or moved. If the app isn't yours, do two things: start a new conversation, and tell the app's maintainer. Sending the same request again won't work, because the existing history still holds the change.